**Join keys carry both forms**

Join keys in the Claude for Manufacturing plugin are six identifiers, and any handoff contract field that holds one carries it in two forms, never only one: the normalized key and the originating system's verbatim value. The normalized form is what joins, and the verbatim form is what a plant person recognizes and searches for. The join-key ladder is in `skills/data-consolidate/reference/join-keys.md`.